For up to 30 days after expiring, a file in the Claude Files API still appears in list results and still answers metadata requests at `GET /v1/files/{file_id}`. Neither sign means it works. Its content download at `GET /v1/files/{file_id}/content` gives a 404, and any Messages request citing its `file_id` fails before inference begins. A job that picks files from a list should skip every entry whose timestamp is earlier than now, and the timestamp to check is `expires_at`.